# Design note: routing a token through a chat-bridge plugin for Claude Code

**Context.** We are building a Claude Code plugin that connects a chat app. It contains an MCP server and a skill, and the server needs a token from the user.

**Declare a channel.** The manifest's `channels` array describes the message channels a plugin offers, and a chat bridge is the typical case. Declaring one lets Claude Code prompt for the configuration when the plugin is enabled. Each entry is a strict object attached to one of our own MCP servers:

- `server` (required) holds the key of that server in `mcpServers`.
- `displayName` (optional) sets the name in the configuration dialog's title, and the server name is used if we omit it.
- `userConfig` (optional) lists the prompts, in the same format as the manifest's top-level `userConfig`.

**Deliver the token through `env`.** Saved channel values replace `${user_config.KEY}` references in the server's `env`, so that is where our token goes. More generally, Claude Code resolves `${user_config.KEY}` in MCP and LSP server config, in exec-form hook `args`, and in skill and agent content.

**Rejected: putting the token in the skill.** We mark the token `sensitive`. Skill and agent text is substituted only with non-sensitive values, so the skill would hold a placeholder where the token was expected.

**Rejected: relying on `headersHelper`.** This MCP field runs through a shell and doesn't accept `${user_config.*}`. Its environment offers `CLAUDE_PLUGIN_ROOT`, `CLAUDE_CODE_MCP_SERVER_NAME` and `CLAUDE_CODE_MCP_SERVER_URL`, with no option values. A helper script would have to fetch the token without help from Claude Code.